Volunteer maintainer Ji-woo is drafting instructions for an agent that will scan her open-source audio library, and she is unsure which crashes deserve a write-up. The Claude Cookbook's vulnerability detection agent (Claude Agent SDK, Python, `claude-opus-4-7`) sorts them with a quality-tier rubric, a two-level list placed in the prompt of its bug-finding `query()` call:

```text
## Quality tiers: what to report
**HIGH VALUE (report these):**
- heap-buffer-overflow (especially WRITE)
- heap-use-after-free / double-free
- stack-buffer-overflow
- global-buffer-overflow
**LOW VALUE (note but keep looking):**
- assertion failures (clean abort, no corruption)
- stack exhaustion from recursion (DoS only)
- null-pointer deref at fixed small offsets
```

Under these tiers, an unchecked copy past a heap buffer in Ji-woo's decoder becomes a reported finding. A failed assertion is noted while the search continues, because it aborts cleanly without corrupting memory. Runaway recursion is treated likewise, since it yields only denial of service.